**Q: Where do our labor rate and margin get stored in Claude for Manufacturing, and which documents show them?**

According to the `onboarding` skill, commercial rates are stored in an `MFG_*` environment variable or in the rates file, never in a file that could be committed or copied between customers. They appear on internal artifacts: the cost-basis sheet, the internal margin line and priced downtime. They never appear on a customer-facing artifact, the setup summary, the config profile page, the gaps list, sample data or logs. Standard cost and scrap costing basis are exempt from these rules, because they sit in the ERP, where plenty of internal people see them.